**Q: I'm building an inventory of our Zoom Phone account's ported numbers, SIP groups and BYOC SIP trunks. What read scopes are involved?**

The Zoom plugin's granular scopes reference (`skills/oauth/references/granular-scopes.md` in anthropics/knowledge-work-plugins) places these endpoints in its Zoom Phone Settings table. Every scope below takes an `:admin` or `:master` suffix:

- "List ported numbers": `phone:read:list_ported_numbers`
- "Get ported numbers details": `phone:read:ported_number`
- "List SIP groups": `phone:read:list_sip_groups`
- "List BYOC SIP trunks": `phone:read:list_sip_trunks`

Notice that the trunk scope leaves "BYOC" out of its name, so the full form is `phone:read:list_sip_trunks:admin` or `phone:read:list_sip_trunks:master`. Ported numbers have one scope for the list and another for details.